Claude Managed Agents is not available on partner-operated cloud platforms, with Amazon Bedrock as the one exception. On Amazon Bedrock, AWS bills the sessions, and Anthropic's published Claude Managed Agents rates don't apply. The $0.08 USD per session-hour runtime rate that Anthropic lists, for example, is not the figure to use when estimating what a session on Amazon Bedrock costs.